Spotter is ThoughtSpot's AI analyst, and it is available as a connector in Claude's connectors directory. With it, users can analyze their data, build and explore dashboards, and take actions without leaving Claude. In Anthropic's September 23, 2026 article, Francois Lopitaux, ThoughtSpot's SVP Product Management, also said the company would like to sell its own agentic products through Claude Marketplace.